The contents of a file that Claude generated reach a Go program inside an HTTP response: the bytes sit in the `Body` of an `*http.Response`, handed back alongside an error value to check first. In the Anthropic Go SDK, the call that produces this pair is `client.Files.Download`. It expects a context, the id string of the wanted file, and an `anthropic.FileDownloadParams{}` value with no fields required.

```go
resp, err := client.Files.Download(ctx, fileID, anthropic.FileDownloadParams{})
if err != nil {
    log.Fatal(err)
}
if _, err := io.Copy(os.Stdout, resp.Body); err != nil {
    log.Fatal(err)
}
resp.Body.Close()
```